**Do I need to press something every time I speak to Claude in voice mode?**

Not by default. Voice mode, Claude's beta feature for spoken conversations on all plans, gives you two ways to talk: hands-free mode and push-to-talk mode. It starts in hands-free mode, where Claude listens continuously and responds at natural pauses in your speech. You just begin talking, and Claude answers when you finish a thought.

Hands-free mode works best somewhere quiet. Push-to-talk is the mode that involves a button: you hold it while speaking and let go when you're done, which helps in noisy surroundings.